# Worked Example: Reading the Verdicts of a Claude Judge

The Claude Cookbook guide to Retrieval Augmented Generation (RAG), published July 2, 2024, measures end-to-end accuracy by using Claude as a judge. For each question, the judge sees the pipeline's Generated Answer and a reference Correct Answer, and it replies with reasoning in `<explanation>` and a true or false result in `<is_correct>`. In the recorded Basic RAG run, Claude 3 Haiku wrote the answers and Claude 3.5 Sonnet graded them. The last two of the 100 questions show two ways to pass.

**An exact match.** One question concerned Anthropic's IPv6 address range. Both answers gave `2607:6bc0::/48`:

```
<content>
<explanation>The Generated Answer is exactly identical to the Correct Answer, stating that Anthropic's IPv6 address range is 2607:6bc0::/48. There are no differences in wording or substance, and all critical information is present.</explanation>
<is_correct>true</is_correct>
</content>
```

**A match in substance.** The final question concerned how to specify an Anthropic API key. The reference named two methods: passing the key directly when initializing the Anthropic client, and setting the `ANTHROPIC_API_KEY` environment variable. The Generated Answer covered both in different words and added code examples. Claude 3.5 Sonnet marked it true, noting that the examples were not required.

**The totals.** The run ended at an end-to-end accuracy of 0.7100, meaning 71 true verdicts out of 100. The retrieval metrics, measured separately, averaged 0.4283 for precision, 0.6592 for recall, 0.7367 for Mean Reciprocal Rank (MRR) and 0.5193 for F1. These absolute values belong to that model pair and will differ on current models.

**The cost.** Processing all 100 questions took roughly 8 minutes 45 seconds. Running the evaluations in full may trigger rate limits, depending on your usage tier.